Midway through the spring term, Hana hooks up the storage service where she keeps her outlines. She wants her study assistant to notice, but she has no wish to repeat questions about her classes and habits.

The law-student plugin from Anthropic's claude-for-legal repository has a flag for this on its setup skill, cold-start-interview:

```
/law-student:cold-start-interview --check-integrations
```

The full interview opens with Part 0, which asks who is using the plugin and what is connected. With `--check-integrations`, the skill re-runs only the integration-availability check from Part 0. It updates the `## Available integrations` section in `~/.claude/plugins/config/claude-for-legal/law-student/CLAUDE.md` without touching her role or the rest of her profile. The flag is meant for use after adding or removing an MCP connector, the link through which Claude reaches an outside tool, so Hana would run the same command if she later disconnected the service.